A checksum comparison keeps failing at an architecture firm. Its developer hashes each request that the blueprint assistant sends, then expects a match with the copy that Anthropic stores when a message is flagged.

The hashes can't be relied on to match. In Enterprise Frontier Safeguards (beta) on Claude Platform, that stored copy is a Transcript, a readable JSON version of one message in a Safety Case (Anthropic's request to investigate messages). It holds the prompt in `request` and Claude's answer in `response`, both in the Messages API's format, and `response` can be `null`.

Anthropic alters the copy: thinking blocks are stripped out, MCP server tokens are redacted, and a placeholder can stand in for an image or document, such as a blueprint. The developer can match on the Transcript's `id`, the message ID. The Safety Case file's `object_key` gives each Transcript's location.